**Enterprise Admin API key with `read:academy`**

An Enterprise Admin API key is the only kind of key that `GET /v1/organizations/academy/enrollments`, the Admin API call for Claude Academy enrollments, accepts. It has to be active and sent whole. The endpoint answers 401 to a Console Admin API key, a Developer API key, a key that was disabled or deleted, and a key that was only partly sent. The key must also carry the `read:academy` scope. If it doesn't, the response is 403 `Missing required scopes. Got: {scopes} Needed: {scopes}`, and the fix is to create a key with that scope.